A developer at a logistics company has her client ask a Model Context Protocol (MCP) server again and again whether a shipment's status has changed. She would prefer that the server announce the change itself, and she wants to find the people defining how that should work.

The MCP Tasks and Events working group covers it. The group has two strands: continuing Tasks development, and defining how servers push state change notifications. The second strand is the one that addresses her repeated checking. Clare Liguori, Peter Alexander, Luca Chang, and Caitie McCaffrey lead the group. Tasks and Events has no Discord channel listed yet, so she has no channel name to look up; the MCP community page "Working groups and interest groups" explains how to join a group.